A first read with likely causes, posted after an alert fires in a Slack channel and without anyone typing a prompt, is how the incident demo begins in Anthropic's webinar description. To produce it, Claude goes through the logs, repos and runbooks. Anthropic attributes the unprompted behavior to a short instruction that makes Claude act on its own. The product in the demo is Claude Tag, meaning Claude in Slack as a teammate, and the webinar is "Claude Tag on-call: A new teammate in your incident channel."